**Starting over doesn't grant Claude folder access**

When Claude can't read an imported project's folder in Chat in Claude Desktop on third-party (3P), running the claude.ai import a second time won't help. Deleting the project first changes nothing about this, and neither does removing the earlier import. In both cases a fresh import creates a new project that points at the very same folder, and the folder has to be added to that new project by hand once more. The place where earlier imports are removed is **Import history**, found in **Settings > Import & export**.